**What the buyer states and what the supplier must state**

An RFQ package built by the `supplier-quote-request` skill, part of Anthropic's Claude for Manufacturing plugin, is a plant's request for suppliers to quote a part. Some of its content sets out the buyer's position, and some prescribes what the supplier has to send back. Timing and tooling ownership turn up on both sides.

| Topic | Stated by the buyer in the package | Required of the supplier in the bid |
|---|---|---|
| Timing | Required first article date and the production schedule the part must land against (Step 3) | Lead time split into first article and production (Step 6) |
| Price and terms | Payment, freight, packaging and liability terms (Step 5) | Unit price at each quantity separately, minimum order quantity, currency and validity period |
| Tooling | Tooling ownership term (Step 5) | Tooling priced separately, and tooling ownership |
| Other | A response due date (Step 6) | Exclusions listed rather than implied |

The two timing entries are deliberately distinct. Step 3 records what the buyer needs before any supplier responds, whereas Step 6 asks each supplier to quote its own lead time. Claude takes the buyer's dates from open demand and planning data. When neither exists, it asks for them directly and notes that they were supplied rather than sourced.

The Step 5 commercial terms are drawn from the plant's configured standard.

Apart from the due date, Step 6 consists of the right-hand column, the mandated bid structure, which the skill calls "the highest-leverage line in the whole package." Its reasoning is that three suppliers left without a format reply in three shapes. The buyer then has to normalise all three by hand before comparing anything, and the resulting comparison is partly the buyer's own reconstruction.